**Sandbox keys that developers can extend in Claude Code**

`excludedCommands`, `filesystem.allowWrite`, `filesystem.ask`, `network.allowUnixSockets`, `network.allowMachLookup` and `ignoreViolations` are keys in Claude Code's `sandbox` settings that stay open to developers under a managed Bash sandboxing policy. A developer's entries are added on top of the entries the organization set in managed settings. Write access can grow by three more routes as well: `Edit` allow rules, the `permissions.additionalDirectories` setting and the `--add-dir` flag each let a developer add paths that sandboxed commands can write to.